**Q: I'm new to this. If the API refuses to sign out our primary owner, can another owner just do it from the Members page in claude.ai?**

No one in a Claude Enterprise organization can sign out that organization's primary owner. The beta Admin API request `POST /v1/organizations/users/{user_id}/sign_out` returns 400 with the error code `cannot_sign_out_primary_owner`, and the **Sign out everywhere** action on the Members page can't do it either. The primary owner has to sign out their own sessions from their account settings in claude.ai.

The restriction looks only at the member's role in your organization. Someone who is an ordinary member with you and the primary owner of a different organization can be signed out normally.